SEP-2577, the Model Context Protocol (MCP) proposal created on 2026-04-14 to deprecate Roots, Sampling and Logging, leaves wire-level behavior unchanged during the deprecation period. No types are removed, capability negotiation stays the same, and no existing implementation breaks. What the deprecation does is send a signal to the ecosystem: stop building on these three features and plan for their eventual removal.